**`inline_agents` and MCP access in Claude Managed Agents**

`inline_agents` turns unsaved, on-the-fly agents on or off under `subagents` and `workflows` in Claude Managed Agents (beta). A saved agent's MCP access is limited by declaring only the servers it needs, but an inline agent can't be limited that way. To allow only listed agents, disable the setting in both places and list at least one agent in each. The type shown isn't available on Amazon Bedrock.

```json
{
  "multiagent": {
    "type": "multiagent_20261001",
    "subagents": {
      "type": "enabled",
      "inline_agents": { "type": "disabled" },
      "predefined_agents": ["agent_01J8XkN5uT3vHpLqRfWdY2"]
    },
    "workflows": {
      "type": "enabled",
      "inline_agents": { "type": "disabled" },
      "predefined_agents": ["agent_01Lm4cV8yQ2tNs7XbKdR5h"]
    }
  }
}
```